The Tunnels API of the Claude API, whose paths begin with `/v1/tunnels`, supersedes the Admin API endpoints at `/v1/organizations/tunnels`. The older Admin API endpoints have not been removed outright: they remain available during a migration window. The Tunnels API itself is in research preview, requires the `anthropic-beta: mcp-tunnels-2026-06-22` header, and may change without a deprecation period.